Okta custom authorization servers can serve as the accepting party in MCP Enterprise-Managed Authorization. With Okta for AI Agents, they accept Okta-issued ID-JAGs through the JWT bearer grant. An ID-JAG, or Identity Assertion JWT Authorization Grant, is the token that an MCP client obtains from the enterprise identity provider and presents to the MCP server's authorization server in order to receive an access token.